**Every code change on our team gets reviewed. Am I right that `ant apply` would let us put changes to our agents through that same review?**

Yes, that is the benefit Anthropic claims for it. Its changelog entry of September 3, 2026 says, "Your agents can now change through the same review as your code." The reason is where the definitions live. With `ant apply`, which arrived in version 1.30.0 of the ant CLI, agents and the related resources (environments, skills, memory stores, and deployments) are described in files in your repository. A change to an agent is then a change to a file, so it can pass through the review your team uses for code. The person running `ant apply` also approves the plan that the command prints.